Staff who did not wait to be shown what was possible, and who instead organized themselves to build new Skills and workflows, were the surprise of one venture fund's AI rollout. Skills there are automations of routine tasks that employees create. The observation comes from Airtree Partner Jackie Vullinghs, responding in a Q&A with Anthropic about firm-wide adoption of Claude Cowork.